A user querying InfiniteWatch customer interaction data from Claude can reach only the data available to them within the organization they selected. The limit comes from scoping: every connection and tool call is tied to that selected organization, with InfiniteWatch authentication and organization selection used for access. The Claude marketplace listing describes this access model for the InfiniteWatch MCP connector.